**Names that stay visible under `sensitivityLabels`**

Setting `sensitivityLabels`, the Microsoft Purview label block list on Claude Desktop's local Microsoft 365 connector, doesn't hide names from Claude. In listings, Claude can still see file names and attachment names. It can see what OneNote notebooks and sections are called. In search results, it can see file names and email headers, such as the subject and the sender.